Portability across clouds narrows the choice of model for an application that tunes how many tokens each Messages API response uses. Six models qualify on all seven cloud offerings, which are Amazon Bedrock, Amazon Bedrock (bedrock-runtime), Claude Platform on AWS, the two Claude Models on Google Cloud offerings and the two Microsoft Foundry hostings. The six are Claude Haiku 5.5, Claude Sonnet 5 and 5.5, and Claude Opus 4.8, 5 and 5.5, and the setting they all support is effort.